**Span totals disagree with the Usage and Cost Analytics API**

*Month-end check: tokens summed from our Claude OpenTelemetry spans come out lower than what the Usage and Cost Analytics API reports. Which one is missing data?*

The spans are the likelier source of the gap. A span records one step of a traced request, and spans aren't a complete record of API usage. Their delivery is best effort, and any caller can leave out a request's spans by turning off the sampled flag in its `traceparent` header.

The Usage and Cost Analytics API also counts requests that have no spans, typically within 4 hours, so give recent traffic that long before comparing. Group by `api_key_id` there to see each Developer API key's usage, which can also help you spot a leaked key.